Reaching people who may want Anthropic's Services, obtaining aggregated reports and knowing when someone has been shown marketing content are three purposes served by a single cookie category on Anthropic's websites. The judgment about who may be interested comes from Anthropic, its service providers and its business partners. Delivering the Services does not depend on these cookies, which Anthropic names marketing cookies.